A photo-printing kiosk buffers button presses while its network link comes up, then sends everything in the request that starts the Claude agent. When a customer taps "stop" or "approve" during that wait, the start request is refused.

The kiosk is filling `initial_events`, the list of events passed when creating a Claude Managed Agents session. At that moment the agent has not taken a turn. The three tool-result kinds, `user.tool_confirmation`, `user.tool_result` and `user.custom_tool_result`, are rejected because no agent turn exists yet. `user.interrupt` is rejected because there is no turn to stop. One such event fails the entire request, and no session is created.

The kiosk should filter its buffer down to the accepted types, `user.message` and `user.define_outcome`. An early "stop" tap can be handled locally by not creating the session at all.